Novelists using a desktop outlining tool pause for lunch and carry on without trouble, but after quitting the program and reopening it the next morning, their plot discussion with Claude is gone.

Both outcomes follow from how the Anthropic SDK's message thread helper, created in Python and TypeScript with `client.beta.messages.thread(...)`, stores history. Message threads are a Messages API beta in which the server holds a conversation, expiring 5 minutes after its last request. The helper keeps the full conversation in memory and replays it once when the API answers `thread_not_found`, `thread_already_continued` or `thread_continue_in_flight`. That replay covers the lunch break.

Memory ends with the process, however, and no API exists to read a thread back. For a conversation to outlast the program, the application has to save its own copy of every message, including Claude's replies, and send that full conversation when it starts a new thread.